**Worked example: trimming a claims agent's prefix on the Claude API**

The Claude Cookbook's cost optimization guide, published August 9, 2026, trimmed the prefix (system prompt plus tool schemas) of an insurance claims agent in three steps. The baseline carried a full underwriting manual, a prose restatement of the tools, and twelve tool schemas.

| Step | Input tokens | Saved |
|---|---|---|
| Bloated baseline | 13,462 | |
| Manual moved to a `read_manual` tool | 2,517 | 10,945 |
| Prose tool recap dropped | 2,125 | 392 |
| Tools deferred with tool search | 1,696 | 429 |

The first three rows came from `count_tokens` in the Python SDK. This call produced the third row, with `SYSTEM_LEAN` as the shortened system prompt, `TOOLS` as the agent's tool definitions, `read_manual` as the added lookup tool and `claim` as the claim record:

```python
clean = client.messages.count_tokens(
    model=MODEL,
    system=SYSTEM_LEAN,
    tools=TOOLS + [read_manual],
    messages=[{"role": "user", "content": f"Claim {claim['id']}: {claim['summary']}"}],
)
print(clean.input_tokens)
```

Subtracting one `.input_tokens` value from the previous one gave the saving for each step.

Step one delivered nearly all of the reduction, because the manual alone was about 11K tokens. Step two removed duplication: the API already renders tool schemas into the request, so describing the tools again in the system prompt only made the prefix larger. Step three marked most tools with `defer_loading: True` so that their schemas stayed out of the prefix until needed. Since `count_tokens` rejects server tools like tool search, the last row was read from `usage.input_tokens` on a request with `max_tokens=1`.

The 429 tokens were a modest gain because the agent had only about a dozen tools. Tool search often pays for itself once schemas run past ~10K tokens, a size that MCP servers hit quickly.